**Q: My PreToolUse hook in Claude Code checks file paths before a tool runs, but our repo is full of symlinks. How can the hook see where a path really leads, and know that the tool opens what it checked?**

Use the `bindResolvedPaths` option, which Claude Code 2.1.359 (January 5, 2027) added for PreToolUse hooks. It is available for command hooks and HTTP hooks.

The option does two things. First, the hook receives `resolved_paths`, the paths that symbolic links lead through. Second, the file tool call opens only those paths. Your hook can therefore base its decision on `resolved_paths` instead of on the link's name alone, and the tool is held to the same paths that the hook was shown.